Ending Claude's view of a bank or card account takes unlinking it, which the user is free to do whenever they want. From that point on, the account's data is no longer visible to Claude. Anthropic described this control in the security and privacy part of its November 5, 2026 announcement of Personal Finance in Claude.